**About to write a C# provisioning script for our agents. Better option?**

Experienced .NET dev, first project with Claude Managed Agents. My plan is a console app that creates all our agents and environments through the SDK.

**Answer.** Skip the console app if you can. The recommended approach is to describe agents and environments in files, keep those files in version control, and sync them to the platform with the CLI command `ant apply`. Your application code then doesn't create them at all.

This fits how the feature works: an agent is persistent, created once and referenced by ID afterwards. Your C# service supplies the agent ID and environment ID when it calls `client.Beta.Sessions.Create`. Creating them through the beta SDK methods remains possible when you must, provided it happens in a setup step that stores the IDs.